The `fallbacks` parameter of the Claude API, which enables server-side refusal fallback, has two forms with different beta requirements. The array form, such as `fallbacks: [{ model: "claude-opus-4-8" }]`, accepts either `server-side-fallback-2026-06-01` or `server-side-fallback-2026-07-01`. The scalar form, `fallbacks: "default"`, needs `server-side-fallback-2026-07-01`. Any other `server-side-fallback-*` value returns a 400. In the TypeScript SDK, the beta value goes in the `betas` array of `client.beta.messages.create`:

```typescript
betas: ["server-side-fallback-2026-06-01"],
fallbacks: [{ model: "claude-opus-4-8" }],
```